An online school has asked Kofi, its only developer, to build a classroom helper that joins Zoom classes, works with the in-meeting chat and manages small-group rooms. He has never built a Zoom bot and wants to know which sample code to read first.

The Zoom plugin's guide to the Meeting SDK for Linux names SkeletonExample as the place to start, since it is a minimal example that joins a meeting. Kofi's two features each have an example of their own. ChatExample covers in-meeting chat, and BreakoutExample covers breakout room management. AllInOneExample is the complete demo with all features, for when he wants to see everything in one program.

A sensible order for Kofi is SkeletonExample first, then ChatExample and BreakoutExample, with AllInOneExample as the full reference.